**`WarmQuery`**

`WarmQuery` is the handle that `startup()` returns in the TypeScript Agent SDK. Its subprocess is already spawned and initialized, so `query(prompt)` on the handle writes the prompt straight to a ready process with no startup latency and returns a `Query`. The prompt is either a `string` or an `AsyncIterable<SDKUserMessage>`. You can call `query()` only once per `WarmQuery`.

```typescript
interface WarmQuery extends AsyncDisposable {
  query(prompt: string | AsyncIterable<SDKUserMessage>): Query;
  close(): void;
}
```